# Flashcards: from route to IAM action

These cards cover workspace and encryption key routes on Claude Platform on AWS, where each action takes the prefix `aws-external-anthropic:`. CMEK stands for customer-managed encryption key, and a registration is the organization's record of an AWS KMS key ARN.

**Front:** A dashboard calls `GET /v1/organizations/workspaces`.
**Back:** It needs `ListWorkspaces`, which is account-scoped and so is granted with `Resource: "*"`.

**Front:** The dashboard opens one workspace with `GET /v1/organizations/workspaces/{id}`.
**Back:** The action is `GetWorkspace`.

**Front:** An inventory job calls `GET /v1/organizations/external_keys`.
**Back:** `ListKeys` authorizes the call.

**Front:** Which actions separate `GET` from `POST` on `/v1/organizations/external_keys/{id}`?
**Back:** `GetKey` authorizes the `GET`, and `UpdateKey` authorizes the `POST`.

**Front:** What value replaces `{id}` in an external key route?
**Back:** The KMS key ARN goes there, after URL encoding.

**Front:** A role holds every encryption key action and nothing else. Can it attach a registered CMEK to a workspace?
**Back:** It cannot. Attachment is authorized by `CreateWorkspace` on `POST /v1/organizations/workspaces` or by `UpdateWorkspace` on `POST /v1/organizations/workspaces/{id}`.

**Front:** The role gains `UpdateWorkspace`. What else does attachment require?
**Back:** The role also needs `kms:DescribeKey`, `kms:Encrypt` and `kms:Decrypt` on the key being attached.

**Front:** A statement grants `GetKey` on a workspace ARN.
**Back:** The ARN has no effect, because external key actions are account-scoped and use `Resource: "*"`.